Lena, a mobile developer, changed one of her saved workflows in her Claude account while a terminal session was open, and the change didn't show up immediately. She also worried that her terminal work might alter what is stored in the account.

Those workflows are skills, and Claude Code (v2.1.273 or later, signed in with the same Claude account) syncs the ones she has enabled. The sync runs when a session starts, and Claude Code then looks for changes about every 10 minutes. It goes in one direction: it reads from the Claude account and never modifies anything there.

To stop it, Lena sets `syncClaudeAiSkills` to `false` in her Claude Code settings. No sync happens when Claude Code uses an API key or runs on a cloud provider such as Amazon Bedrock.